Containers for a farm's irrigation-scheduling agent start up but never reach the server. The developer set up a self-hosted Claude Managed Agents server with the quickstart stack, then copied the server address from his own shell into the launch settings for each session's container:

```bash
export ANTHROPIC_BASE_URL=http://127.0.0.1:8400
```

That value is the cause. It is the right address for the SDK, the `ant` CLI, or a worker running directly on the machine that hosts the quickstart stack. A per-session worker container, which runs `ant beta:worker run`, can't reach the server at `http://127.0.0.1:8400`.

The fix is to set `ANTHROPIC_BASE_URL` in the container to an address of the server that the container itself can reach. For workers on another machine, the server's address is the `https` address of the TLS proxy placed in front of it.